Adoption gates serve as the objective of a Claude eval hillclimb when the goal is cost subject to quality. There are three: a quality band (held-out score within a named band of the incumbent), a cost margin (strictly cheaper beyond a registered margin) and mechanism (the predicted cause shows up in the measurements). They belong in the plan sign-off, because an optimizer optimizes exactly what is registered. One measured search that registered quality alone raised cost per deliverable by 75%.